**Q: Some of my clients read every line, and others won't get past the first page. How does Anthropic's client-report skill deal with such different readers without every report looking different?**

It treats the template and the amount of detail as separate matters. The client-report skill, in the meeting-prep-agent plugin of the anthropics/financial-services repository, says reports should be consistent across clients and calls for a standard template to achieve that. The same set of notes says to match the level of detail to the client, observing that "some want every holding, others want a one-page summary". A standard template supplies the consistency, while the depth of what is shown follows the individual client's preference.